The template's lifecycle rules are the complete set for an Amazon S3 bucket that you create with your own tooling for customer-owned storage in Enterprise Frontier Safeguards (beta). Among other jobs, they delete old versions under `slab/` and `media/` after 3 days and expire inventory reports after 14 days. Copy them from the CloudFormation template that the Claude Console's **Connect storage** dialog provides, and add none of your own. **Test setup** fails if one of the required rules is missing, and it also fails if another rule expires objects.